**Claude asked to open a file that isn't there**

*Text editor tool, Messages API. Claude sent `view` for a path that doesn't exist. What do I return?*

Return an error result that says the file was not found. With the Claude text editor tool (`str_replace_based_edit_tool`), your application answers each `tool_use` request with a `tool_result` block inside a `user` message. For a nonexistent file, put the error text in `content` and set `is_error` to `true`:

```json
{
  "role": "user",
  "content": [
    {
      "type": "tool_result",
      "tool_use_id": "toolu_01A09q90qw90lq917835lq9",
      "content": "Error: File not found",
      "is_error": true
    }
  ]
}
```

The same response applies when Claude tries to modify a missing file as when it tries to view one. Replace the sample `tool_use_id` with the `id` from the call you are answering.